**We're a charter school, and our attorney flagged arbitration and indemnification clauses. Do the Claude for Teachers terms account for public entities?**

They do. Public schools, districts, and charter schools that set up Claude for Teachers also accept the US K-12 Public Sector Addendum, which adapts the terms for public entities. Under it, for example, your state's law governs, and arbitration and indemnification don't apply when state law prohibits them.

The addendum has two limits to tell your attorney about. It leaves the handling of student data unchanged, and it doesn't apply to individual teacher accounts.